**Q: When do structured outputs beat plain text on the Claude API, and are they free in latency terms?**

Choose structured outputs, which enforce a schema on the response, in two situations: when a free-text answer would arrive with a preamble, and when your code would have to parse it. They aren't entirely free. A new or changed schema pays a one-time wait while it compiles. The compiled schema then stays cached only for a while after its last use, so keep schemas and the tool set stable. Availability, parameters and limits are in the Structured Outputs documentation. An enforced shape can cut content the task needs, so check it on your eval of scored tasks as well.